# Reference: which version `opus`, `sonnet` and `haiku` give in Claude Code

Model aliases in Claude Code are short names that stand in for a model version, and the version can depend on the provider.

| Provider | `opus` | `sonnet` | `haiku` |
| - | - | - | - |
| Anthropic API | Opus 5.6 | Sonnet 5.6 | Haiku 5.5 |
| Claude Platform on AWS | Opus 5.6 | Sonnet 5.6 | Haiku 4.5 |
| Claude Models on Google Cloud (Anthropic managed) | Opus 5.6 | Sonnet 5.6 | Haiku 4.5 |
| Amazon Bedrock | Opus 5.6 | Sonnet 5.6 | Haiku 4.5 |
| Google Cloud's Agent Platform | Opus 5.6 | Sonnet 5.6 | Haiku 4.5 |
| Microsoft Foundry | Opus 5.6 | Sonnet 5.6 | Haiku 4.5 |

In Claude apps gateway sessions, the gateway sets both `opus` and `sonnet`. There, `haiku` gives Haiku 4.5 if the gateway offers it. If it doesn't, Claude Code v2.1.354 or later uses the newest Haiku the gateway offers.

Use Claude Code v2.1.354 or later with Opus 5.6 and Sonnet 5.6, and run `claude update` to upgrade.

**Exceptions.** An alias can give an earlier version than the table lists in three cases:

* You are on Amazon Bedrock and use Mantle, or your region keeps an older version.
* Your organization hasn't allowed the listed version.
* You saved the `opus` alias and have fast mode on.

**Pinning.** Aliases update over time. To hold one version, use its full name, such as `claude-opus-5-5`, or set the environment variable that belongs to the alias, such as `ANTHROPIC_DEFAULT_OPUS_MODEL` for `opus`.